**Running a pilot of Claude in a few Slack channels**

An organization that wants to try Claude in Slack with a small group first doesn't have to open it in every channel. Admins can limit Claude to specific channels, for example for the length of a pilot. This is done by restricting where Claude Tag operates. Claude Tag is the admin-provisioned version of the `@Claude` Slack app that replaces the earlier per-user Claude in Slack, and an Owner sets it up once for the team.